**Using Wrike request forms and blueprints from Claude**

Searching for, retrieving, prefilling and submitting a Wrike request form each have a dedicated tool in Claude: `search_requestforms`, `get_requestform`, `prefill_requestform` and `submit_requestform`. The search tool uses the plural "requestforms" and the other three use the singular. Building an item from a blueprint has `create_item_from_blueprint`, with `search_blueprints` for finding blueprints. Both groups belong to the Wrike plugin listed in the Claude marketplace.